**Default-audience tokens in Kubernetes and WIF rules**

Default-audience tokens are service account tokens that every pod in a Kubernetes cluster already has projected. They matter for Workload Identity Federation (WIF), the mechanism that exchanges Kubernetes tokens for Claude API access tokens, because a federation rule with no `audience` matcher matches them along with tokens projected for Anthropic. The exposure is widest when the rule also has a `subject_prefix` of `system:serviceaccount:*`, which covers every service account in the cluster.